**Prompting the reviewer twice for one tool call**

After a reconnect, a Claude Managed Agents client shows a reviewer the same custom tool call they approved minutes ago. The client assumed that a call marked as needing approval hadn't received any, but the marking never changes: an approved call still reads `ask`. The session's events hold the real answer. A prior confirmation there means the result is the only thing left to send, and in `events.list()` a confirmation counts as such only when `processed_at` is present on it.